**Q: New to this. Our collector takes OTLP over HTTP and wants mutual TLS. What do I set so Claude Code telemetry gets through?**

When Claude Code's OTLP exporter runs over `http/protobuf` or `http/json`, the client side of mTLS comes from Claude Code's own variables. Set `CLAUDE_CODE_CLIENT_CERT` for the client certificate and `CLAUDE_CODE_CLIENT_KEY` for its key. A third variable, `CLAUDE_CODE_CLIENT_KEY_PASSPHRASE`, is optional and supplies the key's passphrase. To make Claude Code trust the certificate authority (CA) behind your collector, use `NODE_EXTRA_CA_CERTS`.

These settings cover metrics, logs, and traces alike, as long as the signal uses one of the two HTTP protocols. A signal exported over `grpc` to your own collector takes a different set: `OTEL_EXPORTER_OTLP_CLIENT_CERTIFICATE`, `OTEL_EXPORTER_OTLP_CLIENT_KEY`, and `OTEL_EXPORTER_OTLP_CERTIFICATE`.